Priya is designing a phone app for hikers that answers questions such as "What should I pack for a rainy day trip?" She wants Claude to write the answers, and she needs to decide which part of her system talks to Anthropic.

The secure architecture for an application on the Anthropic API puts her own server in the middle. The phone app sends the hiker's question to that server. The server holds the API key, the secret that authenticates requests, and uses it to call the Anthropic API. When the response arrives, the server forwards the generated text back to the app, which shows it in the user interface.

The same layout applies if Priya later adds a web version. Neither client should call the API directly, because a key exposed in client code can be extracted and used by anyone.